A satellite-imagery company's release board labels every Claude add-on with its newest upload as "live". Analysts complain that one label is wrong, because they are still getting the earlier build.

The Plugins API for Claude Enterprise reports the newest version and the served version separately. A plugin object can look like this:

```json
{
  "served_version_id": "pluginver_01Km7tL4pR9xF5sU2zV3jP6q",
  "served_version_pinned": true,
  "latest_version_id": "pluginver_01Jd5sK2nQ8wE4rT6yU1iO3p"
}
```

Here the plugin is pinned to an earlier version: the two IDs differ, and the newer version is stored but not served. The board should label `served_version_id` as live and flag plugins whose `latest_version_id` is different.

These fields come from `GET /v1/organizations/plugins`, which accepts an Enterprise Admin API key with `read:plugins`. Claude Console organizations and those with HIPAA readiness enabled lack access.